**Design note: what data a Claude Enterprise MCP tunnel shares, and which key encrypts it**

This note covers an MCP tunnel in Claude Enterprise, where a tunnel client in your network connects out to Anthropic and a proxy forwards requests along routes to MCP servers.

**Sent on connection.** When the tunnel client connects, Anthropic receives the tunnel ID, the names you chose for your routes (`docs`, for example), and the version of both the tunnel client and the proxy. Helm deployments also send the chart version. Route names are therefore visible to Anthropic and are not purely local labels.

**Key coverage with customer-managed encryption keys.** Your key does not cover everything about a tunnel. The split is as follows:

- Your key encrypts tunnel names and certificate authority (CA) certificates, limited to those you add while the key is active.
- Anthropic's key encrypts the names of your tokens, certificate fingerprints, and connector URLs.

A CA certificate and its fingerprint fall on different sides: the certificate is under your key if it was added while the key was active, and the fingerprint is under Anthropic's.

**MCP payloads.** Requests and responses that go through the tunnel take their key coverage from the Claude product that sends them. To learn which key applies to a tool call, look at that product's coverage.

**Secrets you hold.** The connect token, the setup token and the TLS private keys are your organization's to secure, using your own secrets-management controls. Replacing the connect token, the server certificate and the CA in time is also your task.